To let an agent tidy up customers' 3D-print job folders, a print-on-demand shop spins up its own containers, tracks each run's state in a table, and polls logs for progress. Maintaining this setup takes more time than the agent logic does.

Two beta parts of the Claude API fit. The Sessions API runs stateful agent sessions in managed cloud sandboxes, and the Environments API configures the sandbox templates that agent sessions use.

```http
POST /v1/environments
GET /v1/environments
POST /v1/sessions
GET /v1/sessions/{id}/events/stream
```

The developer describes the sandbox as a template through `/v1/environments`, runs a session with `POST /v1/sessions`, and follows its events on the stream endpoint, where `{id}` identifies the session. Both APIs are in beta, and beta features on the Claude API are accessed with beta headers.